The Claude Platform Terraform provider is installed from the Terraform Registry with this source address:

```
anthropics/anthropic
```

Released in beta on December 3, 2026, it lets Claude Platform resources be managed as code. On the organization side, it handles resources such as workspaces, service accounts, Workload Identity Federation issuers, and federation rules. For Claude Managed Agents, it handles resources such as agents, environments, vaults, and skills.